**An archive file showed up on disk, so my workspace copy worked, right? First time pulling files from a self-hosted Claude Managed Agents session.**

The file's existence isn't the test. Check two things. First, the copy must have printed no error. Second, list the archive's contents and confirm that the files you expect from the session's `/workspace` appear:

```bash
tar -tf workspace.tar
```

Here `workspace.tar` stands for whatever you named the archive. When both checks pass, unpack it in an empty folder. Finish these checks before you archive the session, because archiving can't be undone and the session can lose `/workspace` at the stack's next check, which can come at once.